A data analyst at a retail chain is charting memory-consolidation jobs per team and finds a surprising pile of them under the organization's default workspace.

These jobs are Dreams, which are asynchronous memory-consolidation jobs, and the analyst's numbers come from the Claude Compliance API feed (`GET /v1/compliance/activities`). The activities `platform_dream_created`, `platform_dream_cancelled` and `platform_dream_archived` each carry a `dream_id`, a tagged ID like "drm_01HX...", and may carry a `workspace_id` like "wrkspc_01HX..." for the workspace the dream belongs to.

One rule can explain the pile: when organization-scoped credentials are involved, `workspace_id` holds the organization's default workspace. The analyst should therefore read that bucket with care, join a dream's events on `dream_id`, and allow for `workspace_id` being missing or null, since the field is optional.